One request to Claude can touch several kinds of expertise at once. A quarterly presentation for the board, for example, may call for a set way of pulling financial data together and also for the company's approved fonts and layout templates. A user who has saved each approach separately need not list them one by one in the prompt. This coordination is a property of Skills in Claude, which combine on their own when the work spans more than one area.